**Where a requested score chart goes**

"Can I see the scores as a chart?" is a fair request from someone whose eval hill-climb uses the lite report, which consists of a summary table and per-case rows. The claude-api skill meets it by adding a new page in the same place as the existing report and leaving `report.html` intact. An on-page diff or a dashboard is handled the same way. Instructions for constructing these extras sit in the part of the skill's report schema titled "Pages beyond `report.html`".